# Worked example: joining last month's production to the ERP

A user of Anthropic's Claude for Manufacturing plugin types: "Pull last month's production together with the ERP." The request falls to the `data-consolidate` skill. Its other listed triggers are "pull the data together," "consolidate the exports," "build the dataset," "join production to the ERP," and "why don't these numbers match." The skill is also meant to run before any reporting or quoting skill.

The skill's quick start lays out what follows:

```
→ Read the export folder; identify each file by name and header signature
→ Report each source's timestamp and coverage window before joining anything
→ Pull the ERP (NetSuite or Infor M3) and any live CMMS connector scoped to the same window
→ Normalize keys up the ladder, logging every rule that fires
→ Join around the five anchors: part, production work order, sales order, lot, asset
→ Classify every mismatch, propose each fix, apply nothing without a yes
→ Emit the dataset and the data quality report
```

Here the ERP is the plant's enterprise resource planning system and the CMMS is its maintenance management system. A key is an identifier shared between records. The skill keys on six of them: part number, production work order, sales order, lot, asset and supplier. Five of these serve as the anchors that the join is built around, and supplier is the one that is a key without being an anchor.

Suppose a part number in the production export finds no partner in the ERP item master. The skill calls for that key to be placed in one of eight mismatch classes and for a specific correction to be proposed, instead of adding one to a tally of failures. The correction is applied only if the user says yes.